# Design Note: Data Defaults for a Claude Code Rollout on Claude for Enterprise

This note records what an organization gets by default when its developers use Claude Code on an Enterprise plan, and which behaviors require action.

**Training.** Enterprise is a commercial plan, alongside Team, the API, third-party platforms, and Claude Gov. Code and prompts sent to Claude Code under commercial terms are not used by Anthropic to train generative models. That changes only if the customer chooses to provide data for model improvement, such as through the Development Partner Program.

**Retention.** The standard period for Team, Enterprise, and API users is 30 days. Zero data retention (ZDR) should not be assumed. It is available to qualified accounts for Claude Code on Claude for Enterprise, it sits outside the standard Enterprise plan, and the account team switches it on per organization after confirming eligibility.

**Survey prompts.** Developers may see a session quality survey, "How is Claude doing this session?", and afterward an optional follow-up asking to share the session transcript with Anthropic. Three conditions keep that follow-up from ever appearing:

- The organization has ZDR.
- Organization policy disables product feedback.
- `CLAUDE_CODE_DISABLE_NONESSENTIAL_TRAFFIC` is set.

An organization without ZDR therefore still has two ways to suppress the follow-up.

**Surveys and training.** Where the follow-up does appear, a developer's answer does not alter data training preferences. Neither survey responses nor the session transcripts submitted after the rating prompt can be used to train Anthropic's AI models.